What ends up running in the container is `/setup renew-cert --output=dir:/data`, with none of the `init` arguments, when an operator types `docker compose run --rm setup renew-cert --output=dir:/data` to renew an MCP tunnel's server certificate. This applies to programmatic-access Docker Compose deployments of MCP tunnels on Claude Platform, which are in research preview. The CLI arguments take the place of the `setup` service's `command`, where the `init` arguments live, and leave the service's `entrypoint` as it was.